A market-research agent enables a charting tool once it has gathered data. Usually the announcement works, but it returns a 400 whenever the model's last turn paused right after a server-side tool returned its result. A plain text note in the same position goes through.

On the Claude API, a mid-conversation tool change is a `tool_addition` or `tool_removal` block inside an appended `role: "system"` message, under the beta `mid-conversation-tool-changes-2026-07-01`. This keeps earlier reasoning valid on models with preserved thinking, such as Claude Fable 5.2.

A system message carrying a tool change must follow a user message, and the turn holding `tool_result` blocks qualifies. Directly after a paused assistant turn ending in a server-tool result, a text-only system message is accepted but a tool change is rejected with a 400. Resume the paused turn first, then announce the charting tool after a user message.